A Compliance Access Key with the `read:compliance_user_data` scope covers session transcripts in Anthropic's Compliance API as well as chat, message, and file content. The same key authenticates the local session endpoints, which return sessions on users' machines or in Claude add-ins, and the remote session endpoints, which return sessions in the cloud. Both endpoint families serve Claude Enterprise content only.